Several engineers at a robotics firm say they asked to be let into the company's Claude organization and never got in. Their department administrator wants to see whether those asks were approved or cleared away in a batch.

Anthropic's Compliance API records join requests in `GET /v1/compliance/activities`. A user's request is `org_join_request_created`. Its outcome is `org_join_request_approved` (an admin approved it), `org_join_request_instant_approved` (it was approved instantly), `org_join_request_dismissed` (an admin dismissed it) or `org_join_requests_bulk_dismissed` (an admin dismissed requests in bulk).

```http
GET /v1/compliance/activities?activity_types[]=org_join_request_created&activity_types[]=org_join_request_dismissed&activity_types[]=org_join_requests_bulk_dismissed
```

She should not confuse these with parent-organization join proposals, which have their own types: `org_parent_join_proposal_created` for a new proposal and `org_join_proposal_decided` for the approve or reject decision on it.